**My coworker and I have the same plan. Could our usage be counted differently?**

*Her message box still shows Chat and Cowork as two options and mine doesn't. Our numbers don't seem to line up.*

It's possible. A message box that offers both **Chat** and **Cowork** means the unified Claude experience, in which chat and Claude Cowork share one conversation, hasn't been enabled for her account yet. Accounts on the same plan can differ on this. While accounts are moving to the unified experience, usage may be measured slightly differently for those that have it and those that don't. The kind of work matters too, since longer tasks that search the web, run code, or create files generally consume more than quick questions.